**Timeline: from first run to later tuning in the regulatory-legal plugin**

This sequence follows a user who takes the quick start path of `cold-start-interview`, the setup skill of the regulatory-legal plugin in the anthropics/claude-for-legal repository.

**At the opening.** The skill has Claude explain its job, which is to watch the user's regulators and report when something moves. Since movement happens daily, Claude says that it needs to know what actually matters to the user, so that it is not "crying wolf."

**At the connector check.** Claude is instructed to look at what responds, not at what is configured. Being listed in `.mcp.json` makes a connector merely "available," and only an actual response makes it "connected." The skill says that mixing up the two destroys trust, so a ✓ has to rest on a successful call to a simple MCP tool such as a list or a search, never on configuration alone.

**At the close.** Claude tells the user that the commands are ready and that defaults were filled in. An output that feels off usually traces to a default in need of tuning, and the skill that produced it will name the default.

**After adding a feed provider.** The skill's example directions are Settings → Connectors → Add → [provider] → sign in for Claude Cowork, and, for Claude Code, adding the provider's MCP to the config or through `/mcp`. The user then runs:

```
/regulatory-legal:cold-start-interview --check-integrations
```

**At any later time.** The first command below does the whole interview, and the second repeats one part of it:

```
/regulatory-legal:cold-start-interview --full
/regulatory-legal:cold-start-interview --redo <section>
```